# Decision guide: is fast mode worth testing for your Claude agent?

Fast mode is a Claude API beta that speeds up output. Four questions determine whether it belongs in your latency tests.

**Which model does the agent run on?** Within the group of Claude Opus 5.5, Claude Sonnet 5.5 and Claude Haiku 5.5, fast mode is limited to Opus 5.5. An agent on Sonnet 5.5 or Haiku 5.5 needs other levers.

**Can the request carry a beta?** The speed setting and the beta name go together. In the Python SDK, the arguments are:

```python
speed="fast", betas=["fast-mode-2026-02-01"]
```

**Does the budget absorb double rates?** The Claude Cookbook's latency optimization notebook uses list prices from October 16, 2026, under which fast mode multiplies each token rate by 2.0. Standard Opus 5.5 rates per million tokens are $4.00 for input, $5.00 for cache writes, $0.20 for cache reads and $20.00 for output, so fast mode makes them $8.00, $10.00, $0.40 and $40.00. For comparison, in the same order, Sonnet 5.5 lists at $2.00, $2.50, $0.10 and $10.00, and Haiku 5.5 at $0.10, $0.125, $0.01 and $0.50.

**Which wait do your users feel?** Measure p50, the time that half of tasks finish within, and p90, the time that 90% finish within. If fast mode moves one more than the other, weigh the result by use case:

- A call center voice agent is judged by its long silences, so prioritize p90.
- A trader waiting on an earnings call summary experiences the typical wait, so prioritize p50.
- If the complaint is a rare stall, put a limit on the longest task.

Results can differ from run to run because latency changes with service conditions.